**Glossary: proxies, tokens and inspection choices in a Claude Enterprise MCP tunnel**

**Forward proxy.** Your network's HTTP proxy for outbound traffic. The tunnel stack's setup component and tunnel client can use it to connect to Anthropic, even when it intercepts TLS.

**`mcp-proxy`.** The stack's own proxy, separate from the forward proxy. It is one end of a second TLS session whose other end is Anthropic. MCP requests and responses travel in that inner session, so a forward proxy that inspects the outer connection still can't read them.

**Setup token.** A tunnel token whose holder can add a certificate authority (CA) to the tunnel or revoke one. Any TLS-intercepting forward proxy can read it.

**Connect token.** A second tunnel token. A forward proxy reads it, along with your tunnel hostnames, when it inspects all connections. Someone with both tokens can impersonate the stack's proxy, which is why the setup token should be revoked once setup is finished.

**Exempt the tunnel client.** The choice that keeps the connect token hidden. The forward proxy sees nothing beyond the setup component's requests and its setup token. Two hostnames must be exempted. Because the exempt connections carry no Tenant Restrictions header, Tenant Restrictions (network-level access control) don't apply to them.

**Inspect all connections.** The choice reserved for a forward proxy that you trust with both tokens; don't use it otherwise. The proxy needs WebSocket settings. After the tunnel client's image trusts the proxy's CA, the proxy can also send requests of its own to your MCP servers, so require OAuth on each server.